**Which File to Delete: Four Agent Battle Fixes Compared**

Four remedies in the `/cwc-fix` command of Agent Battle, the Minecraft workshop for Claude Managed Agents in anthropics/cwc-workshops, involve removing a file. They differ in the symptom that calls for them and in what gets renewed.

| Symptom | Command | Purpose |
|---|---|---|
| Bot log shows `superseded by another registration` | `rm .relay-key && ./setup.sh --restart` | Mints a fresh relay key on this machine |
| `my_agent.py` says "no tools" or hangs forever at "looking for existing agent" | `rm -f .agent_cache.json`, then retry | Removes a stale cache pointing at a dead agent |
| Tunnel unreachable in SOLO mode | `rm -f /tmp/cf-tunnel-8888.log && ./setup.sh`, plus `rm -f .agent_cache.json` | Re-mints the tunnel |
| Cause unclear | `./setup.sh --restart && rm -f .agent_cache.json` | Fresh world, bot, relay registration and agent |

The `.relay-key` deletion answers a conflict between machines: setup ran in two places with the same copied repo or key.

The file `.agent_cache.json` appears in three rows for different reasons. In the second row it is the fault itself. In the SOLO row it is a consequence, since re-minting the tunnel changes the public hostname and the agent's MCP URL moves along with it. In the last row it is one half of what the command calls the universal fix, intended for cases of doubt. That reset takes about 30 seconds, and the participant then runs `python3 my_agent.py` again.